**I made a new bundle while connecting my AWS role. Is it live everywhere now?**

*Also, I was planning to add the same role to a second bundle for another team. Can Claude Tag do that?*

No to both. In the **Connect an AWS role** dialog you pick a bundle from the **Access bundle** list, or create one (**New bundle** if shown, a **Bundle name**, then **Create bundle**), and click **Connect role**. The bundle holds the connection and determines where it applies. One created in this dialog applies nowhere until you choose places for it.

A role can be connected in one bundle only, so apply that bundle wherever the second team needs it. Claude then uses the role in the channels where the bundle applies, within the limits for channels with guests and Slack Connect channels.